The Python SDK method `client.user_profiles.update()` is called on an `anthropic.Anthropic()` client and edits a Claude Platform user profile. Its first argument is the profile's ID, followed by the fields to change. Here `profile_id` holds the stored `uprof_` ID:

```python
client = anthropic.Anthropic()

profile = client.user_profiles.update(
    profile_id,
    external_user_details={"account_status": "suspended"},
    metadata={"trial_cohort": ""},
)

print(profile)
```

This call records that you suspended the account, and the empty string removes the `trial_cohort` key from `metadata`. Fields that aren't passed keep their stored values.